A developer at a trade association has already embedded Zoom calls in the members' portal. Now the events team wants members to watch the large quarterly broadcast there too, without leaving the site, and she wonders whether she needs a different toolkit for that.

The Zoom Meeting SDK can join webinars, not just meetings. This is stated in the webinars reference inside the meeting-sdk skill of the Zoom plugin, a Claude plugin for planning, building and debugging Zoom integrations that lives at `partner-built/zoom-plugin` in Anthropic's knowledge-work-plugins repository on GitHub. The reference, `skills/meeting-sdk/references/webinars.md`, covers what is specific to webinars: joining them on the web and native platforms, registration tokens, attendee and panelist roles, Q&A, raising a hand, and promoting or demoting attendees.